**A long list that doesn't ride on every request**

Aiko develops a code-search server for the Model Context Protocol (MCP). One operation needs the client's roots, so she looks for them among the per-request metadata, finds nothing, and considers inventing a field that every client must fill in.

The omission is deliberate. SEP-2575 ("Make MCP Stateless", created 2025-06-18) intentionally leaves roots out of the per-request `_meta` fields. Servers that need them MUST request them through the `ListRootsRequest` mechanism of MRTR, the design in SEP-2322 that embeds server-to-client interactions inline in responses. This avoids putting potentially large root lists on every request. It also follows the "pay as you go" principle, under which overhead appears only where the functionality is required.

Aiko drops the custom field and has that one operation ask for roots. SEP-2575 is a Final, historical record, so she confirms details in the current MCP specification.